**After compacting on Amazon Bedrock, can I stop sending the beta?**

*Asked by someone assuming a one-time opt-in:* I asked Claude for a conversation summary with compaction on demand through InvokeModel. I figure the beta was needed only for that one call. Can my follow-up requests omit it?

**Answer:** No, not while they carry the summary. With compaction on demand, a beta feature on supported models on Amazon Bedrock's `bedrock-runtime` endpoint, the request that asks for a summary gets back a response holding one `compaction` content block. Each later request that includes this block must send the `compact-2026-09-04` beta too, in the same way the summary request sent it. Those follow-ups go through the InvokeModel API as well, since the feature isn't called through Converse.